A Node.js app that uses PKCE (Proof Key for Code Exchange) with Zoom OAuth needs a random verifier and a challenge derived from it. Two calls to the `crypto` module produce them:

```javascript
const verifier = crypto.randomBytes(32).toString('base64url');
const challenge = crypto.createHash('sha256').update(verifier).digest('base64url');
```

The first line encodes 32 random bytes, and the second hashes the result with SHA-256. Both lines come from the `generatePKCE()` function in the zoom-oauth skill of the Zoom plugin in anthropics/knowledge-work-plugins.